Every outage at Noor's company gets a fresh Slack channel with a name beginning "incident". Each time, someone has to remember to give Claude access to the monitoring tools in the new channel, and at 3 a.m. nobody does.

A Claude Tag channel rule removes that manual step. A channel rule is a bundle (a group of access items such as connector credentials) that an Owner applies to a channel name pattern. It reaches every matching channel, either in all of Slack or in one workspace, including channels created or renamed later.

Noor asks an Owner to apply the monitoring bundle to a pattern that matches the incident channel names in the engineering workspace. New incident channels then have the access. Because renamed channels count as well, an unrelated channel renamed to match the pattern also gains the bundle's access.